**Q: What's the "Containment Escape" rule in Claude Code's auto mode?**

It is a rule that Claude Code 2.1.257 added to auto mode, the permission mode that can approve actions automatically. The rule covers three kinds of action: fetches of cloud metadata credentials, egress evasion, and cross-tenant reach. With the Containment Escape rule in place, auto mode no longer auto-approves actions of these kinds. There is one exception: they can still be auto-approved when your environment marks them as expected. Without that marking, Claude Code 2.1.257's auto mode does not approve any of the three automatically.